**I'm new to this. What do I need lined up before I start on single sign-on between Claude Desktop and our LLM gateway?**

Three things have to be in place. The first is an LLM gateway that can validate JSON Web Tokens (JWTs) and that meets Claude Desktop's gateway requirements. LiteLLM, Kong, Envoy, and Azure API Management can all validate JWTs.

The second is admin access to your identity provider, because you will register a new application there. Microsoft Entra ID and Okta both work, and so does any other OpenID Connect provider that doesn't require a client secret. Google Workspace requires one, so it doesn't qualify.

The third is a way to push managed configuration to user devices. Your existing MDM (mobile device management) tool covers this.